**When a call dies in my Claude eval, I write a row with grade 0 to `results.jsonl` so the case isn't lost. That's the safe choice, isn't it?**

No, and in the `/claude-api build-eval` layout it causes two separate problems. The runner resumes by the `(case, rep)` key, meaning the pair of case and repetition number, and it skips any key that already has a row. Your placeholder occupies that key, so the case is skipped on every later resume and never gets re-run.

Your score is also distorted, because an infrastructure problem such as an API error or a grader crash gets counted as though the model answered badly. Attempts that failed before producing a scorable output belong in the `errors.jsonl` sidecar and never in `results.jsonl`.